The context window sets how much text a language model, such as the one Claude is based on, can look back on and reference while it generates new text. It serves as the model's "working memory." With a larger window, the model can process and respond to prompts that are longer and more complex. With a smaller one, the model might have limited ability to handle long prompts or to maintain coherence as a conversation extends.